**TypeScript MCP client tutorial: requirements**

The TypeScript edition of "Build an MCP client", part of the 2026-07-28 Model Context Protocol (MCP) documentation, walks through writing an LLM-powered chatbot client that connects to MCP servers. It runs on macOS, Windows or Linux. Before starting, the machine needs Node.js 24 or higher and the latest version of `npm`. The tutorial's code also requires the TypeScript MCP SDK at version 2.0.0 or higher, so a project on an earlier SDK release does not meet the requirements.